Understanding why code broke is usually harder than writing the fix: a failing test suite may produce an error message that points to a symptom rather than the cause. That argument opens a guide to analyzing errors, tracing root causes and implementing fixes faster with Claude.ai and Claude Code. Anthropic published the guide on October 28, 2025, under the title "Fix software bugs faster with Claude."